"Substantially ahead of anything anyone else was doing" is how one customer's engineer described Anthropic at many points during the three years before he spoke. The assessment is his own and appears in an Anthropic customer case study, where he also called Opus 4.6 "absolutely groundbreaking." It comes from Jordan Weir, a Senior Engineer at Spellbook, which runs its contract review agents on Claude.